**Token counting and inference profile listing on Bedrock**

When Claude Code runs on Bedrock, it performs token counting and lists inference profiles. On December 16, 2025, those two operations started honoring the base URL set in the environment. The release was Claude Code 2.0.71, and the environment variable it came to respect for them was `ANTHROPIC_BEDROCK_BASE_URL`.